**Local Recording Guide (zoom-meeting-sdk-windows)**

The Local Recording Guide, `examples/local-recording.md`, is where the zoom-meeting-sdk-windows skill sends developers who want to record meetings with the Zoom Windows Meeting SDK. Its subject is local MP4 recording. The guide covers the permission request workflow, monitoring of the `zTscoder.exe` encoder, and gallery view vs active speaker. The skill is included in the partner-built Zoom plugin in Anthropic's knowledge-work-plugins repository.